Suppose a developer wants Claude to request several tools in one response rather than one tool per turn. Targeted prompting makes that more likely on every Claude model. If the model is Claude 4 or later, the behavior is already the default for requests that benefit from multiple tools. The Claude API calls this parallel tool use, and it shows up as multiple `tool_use` blocks within a single assistant turn.